**`file` blocks: the building units of `anthropic_skill`**

A `file` block describes one file of the folder that the Anthropic Terraform provider's `anthropic_skill` resource publishes as a skill. It sets `path` and exactly one of `source` (a file on disk, which may be binary) or `content` (text in the configuration).

```hcl
file {
  path   = "my-skill/SKILL.md"
  source = "skills/my-skill/SKILL.md"
}

file {
  path    = "my-skill/notes.txt"
  content = "Use short sentences."
}
```

Every `path` begins with the same top-level folder, `SKILL.md` sits directly in it, and the folder's name must match the `name` in the `SKILL.md` frontmatter.